**Planning a Managed Agents project on Claude Platform on AWS**

Anyone checking which Claude Managed Agents features can be used on Claude Platform on AWS has one more item to count from October 14, 2026 onward. A design that had set the feature aside because the platform lacked it can be revisited. The feature that Claude Platform on AWS gained that day was scheduled deployments.